A security lead asks two questions before a rollout: do her existing scanners have to go, and what happens if her organization can't use Anthropic's managed products? "The path to an AI-native SDLC", Anthropic's article of December 17, 2026, covers both. Claude Code's security tools run in addition to an organization's current scanners, so the scanners stay in place. For teams that can't use the managed products, the article says the practices still apply. Those teams can run `/security-review` and the open-source security review GitHub Action themselves. The article also says a security lead should be among the rollout's owners from the start, so she would be involved when targets and risk levels are first agreed.